Two hosts side by side over a gradient background, or one host centered when alone, is the layout produced by a complete Zoom Apps SDK example in the Zoom plugin. The code starts immersive mode and paints the gradient on a canvas. It keeps the arrangement current through `zoomSdk.addEventListener('onParticipantChange', ...)`, whose handler calls `getMeetingParticipants()` again before repositioning the video feeds. The example class is named `PodcastLayout`, and it shuts down like this:

```javascript
async stop() {
  await zoomSdk.closeRenderingContext();
  this.active = false;
}
```